# Agent IDs or a workspace ID: what to give the authorization server

After a `wag` credential exists in a Claude Managed Agents vault, the MCP server's authorization server still has to learn about your organization and your agents. This guide covers that step for workload authorization grants (WAG), the by-request beta on the Claude API in which agents call MCP servers as themselves.

**Start with the issuer.** The `auth` object in the credential creation response includes an `issuer` URL, like `https://identity.anthropic.com/issuers/iss_abcdefghijklmnopqrstuv`. It identifies your organization in every grant, which is the short-lived token that Anthropic signs for an agent. Register the full URL and give your agents access. Where to do so varies by server, so search its documentation or admin settings for how to accept workload authorization grants. The URL doesn't open in a browser, and every `wag` credential in your organization has the same one.

**Then see what else the server asks for.** Sharing a vault doesn't merge agents, because the credential specifies the server and not the caller. Each agent's grant carries its own agent ID, and each agent gets its own access token. You might need one of these identifiers:

| Identifier | What to supply | Coverage |
|---|---|---|
| Agent IDs | The ID of every agent that calls the server, including each one in a multiagent session | The agents you include |
| Workspace ID | The ID of the workspace where the sessions run | Every current and future agent in that workspace |

An inline agent uses the identity of the session's agent. For example, in a multiagent session where a coordinator and a lookup agent both call the server, include both agent IDs. With a workspace ID, an agent added to that workspace next month is covered as well.